**Q: Shouldn't `PermissionPolicy: "auto"` work? That's what I expected to write for my agent's toolset in Go.**

In the Go SDK for Claude Managed Agents (beta), `PermissionPolicy` takes a union struct instead of a string. The type is `anthropic.BetaManagedAgentsAgentToolsetDefaultConfigParamsPermissionPolicyUnion`, and you choose the auto policy by setting its `OfAuto` field to an empty `&anthropic.BetaManagedAgentsAutoPolicyParam{}`.

```go
DefaultConfig: anthropic.BetaManagedAgentsAgentToolsetDefaultConfigParams{
    PermissionPolicy: anthropic.BetaManagedAgentsAgentToolsetDefaultConfigParamsPermissionPolicyUnion{
        OfAuto: &anthropic.BetaManagedAgentsAutoPolicyParam{},
    },
},
```

Reading from the outside in: `DefaultConfig` is a field of `anthropic.BetaManagedAgentsAgentToolset20260401Params`, the agent toolset's settings. Its type, `anthropic.BetaManagedAgentsAgentToolsetDefaultConfigParams`, contains `PermissionPolicy`, and the union is that field's value. The toolset itself is one element of the `Tools` slice that you pass to `client.Beta.Agents.New` when creating the agent.